Priyanka checked the URL three times. Her request for the list of team groups with their own Claude Code configuration kept returning `404`, and she assumed she had mistyped the path.

The path was right: `GET /v1/organizations/claude_code/managed_settings/rbac_groups` lists the RBAC (role-based access control) Groups that have Claude Code managed settings. It belongs to the Claude Code Managed Settings API, a beta for Claude Enterprise organizations only, and every request has to include the beta header:

```bash
-H 'anthropic-beta: ce-claude-code-managed-settings-2026-10-06'
```

Leaving that header out produces a `404`. The same status comes back when the calling organization is not enabled for this beta, even with the header present. Priyanka should first add the header to every call, including those for later pages. If `404` persists, the next thing to check is whether her organization is enabled for the beta.